**Worked example: adding an AWS account to an existing CVP approval**

Priya is an admin of an organization on a Claude Enterprise plan. Her organization is approved for the Cyber Verification Program (CVP), uses the program's restricted model, and has a committed contract. It is moving to Claude Desktop on a cloud provider and has chosen Amazon Bedrock.

She begins by giving CVP its own entry in the migration schedule. Access of this kind is granted to the organization through the program and then turned on for each platform in use, so it needs a separate step and lead time.

Eligibility is her first check. CVP availability on Amazon Bedrock is limited, and the Cyber Verification Program article says who qualifies.

Next she asks whether she has to apply again. She does not, because she is adding a cloud account to an organization that is already approved. In the Verification Portal she links the AWS account to the same Anthropic organization, and she also turns on the organization's access tier for that account. A colleague who runs a second Claude organization at the company is in a different position: each Claude organization needs its own application.

Timing comes last. On cloud providers, access to the program's restricted model follows approval by about five business days, and her colleague adds that wait after the expected approval date. Priya's committed contract adds a form and a private offer in the cloud marketplace, so she puts both in the schedule ahead of the day when the CVP users move.